The engineering lead at a health data processor wants her team's terminal coding work with Claude to fall under the company's health data agreement. Several engineers also run coding sessions in the cloud, and she needs to know what they would give up.

The step she is weighing applies to a Claude Enterprise organization with HIPAA enabled: the Primary Owner applies the HIPAA configuration to Claude Code (local mode) and Cowork (local mode). It is currently available only to organizations with an Anthropic account team.

Afterward, the Business Associate Agreement (BAA) covers Claude Code in the terminal and in the Code tab of Claude Desktop, plus Cowork in Claude Desktop. Cloud features such as Claude Code cloud sessions, Claude Code Remote Control, and Cowork in the cloud aren't available. The Primary Owner can't remove the configuration, so the cloud users need to hear this beforehand.